**Formatting dates for TRES Finance settings**

ISO 8601 with timezone is the required format for DateTime values sent to the TRES MCP GraphQL API, for instance when setting a sync start date:

```graphql
minLastSyncedAt: "2025-01-01T00:00:00+00:00"
```

The `+00:00` at the end supplies the timezone. A wrongly formatted value is what the tres-settings-management skill, from the TRES Finance plugin for Claude Code, identifies as the meaning of a DateTime parse error.